**New tunnel** is the Claude Console button that creates an MCP tunnel, the research preview feature that connects Claude to a private MCP server. It is on the MCP tunnels page at `platform.claude.com/workspaces/default/resources/mcp-tunnels`. Each tunnel belongs to one workspace, so select the workspace in the sidebar picker first, then click the button and give the tunnel a name. When credentials are provisioned manually, as in the quickstart, **Set up programmatic access** stays off.